**Q: I've typed out the browser actions in the Claude API beta and made `value` on `form_input` a plain string. Is that the whole story?**

No, a string-only type is too narrow. In `BetaBrowserFormInputInput`, `value` has the type `BetaBrowserFormInputValue`, which can be a string, a number or a boolean. Booleans are what checkboxes use. The input has two other fields. The `target` field is a `BetaBrowserRefTarget`, meaning an element reference from a prior `read_page` or `find` result. The `tab_id` field is optional, accepts a string or null, and defaults to the active tab when omitted. An input with a numeric value looks like this:

```json
{
  "target": { "type": "ref", "ref": "ref_7" },
  "value": 2
}
```